**Is checking `stop_reason == "compaction"` enough to detect every compaction pause?**

*My loop branches on that one condition. I believe any pause is always reported with that stop reason.*

One case slips past it. With `pause_after_compaction` set to `true` on the `compact_20260112` edit, the Claude Messages API's threshold compaction beta (header `compact-2026-01-12`) stops after the step that summarizes older context. If safeguards block the summary, the API pauses as well, but the stop reason is `refusal`. A test for `compaction` alone never sees that pause.

To catch every pause, look in the response content for the `compaction` block, the block that carries the summary. After finding it, check whether its `content` holds a summary. A blocked summary leaves it `null` (`None` in Python), and you then need to keep your original messages when continuing.